While tidying his list of Claude Code background sessions, a technical writer named Arjun removed one too many. The deleted row held a half-finished restructuring of an API guide, and he assumes he has to explain the whole job again from the start.

He can get it back from the agent view, the list of sessions he was tidying. Claude Code 2.1.212 (July 17, 2026) changed what typing `/resume` does there: it opens a picker of past sessions, including sessions deleted from the list, and resumes the chosen one as a background session. Arjun types `/resume` in the agent view, finds the guide session in the picker, and selects it. The session returns as a background session.